**Where does the gateway's static key go in the self-hosted Claude Managed Agents config, and how do I get it sent as `x-api-key`?**

The key itself never goes in the settings file. Store it in an environment variable, then name that variable in `inference.credentials`. For the `gateway` provider with one long-lived key, the block looks like this:

```yaml
inference:
  credentials:
    supplier: env
    env: { var: LLM_GATEWAY_KEY }
    send_as: { header: x-api-key }
```

`send_as` chooses the header that carries the key, here `x-api-key`. Omit it and the self-hosted Claude Managed Agents server sends `Authorization: Bearer <key>` instead. On Docker Compose, you also need to pass the variable to the server.